Shoppers at an online camera store ask its assistant to compare three lenses. The answer comes back as one dense block of prose with focal lengths and weights buried mid-sentence. The assistant now runs on Claude Fable 5.1, and its prompt still carries a long block wrapped in `<avoid_excessive_markdown_and_bullet_points>` tags that discourages bold text, italics and most lists.

Depending on the model, a prompt that strict can suppress structure the content needs. Claude Fable 5.1 already formats sparingly, so the heavy restriction works against a comparison that would be easier to read with some layout. On Claude Fable 5.1 there are two options: remove the anti-Markdown prompt entirely, or replace it with a shorter formatting rule. The store might try something like this:

```text
Write in prose by default, and use structure when comparing products side by side.
```